**Q: Our Claude for Outlook manifest has `disabled_features=mail.delete`, and our bootstrap endpoint also returns `disabled_features`. Do the two lists get merged?**

No, there's no merge. When a bootstrap endpoint or your organization's own Microsoft Entra claims return a `disabled_features` list, that list takes the place of the one in the Claude for Outlook manifest.

`mail.delete` is the entry that stops Claude from deleting users' mail in the add-in. If the returned list leaves it out, the manifest entry no longer applies. Add `mail.delete` to the list your bootstrap endpoint or Entra claims return as well, then confirm by asking Claude to delete a test email.